**Can one bad plugin version be deleted?**

A single version cannot be removed through the Claude Enterprise Plugins API. Deletion works on the whole plugin: all versions and all their files go with it, irreversibly, just as when an administrator deletes the plugin in claude.ai. The confirmation is an object with `type` set to `"plugin_deleted"` that carries `plugin_id` and `id`. The operation is `DELETE /v1/organizations/plugins/{plugin_id}`, which requires `write:plugins`. In the Python SDK it reads:

```python
deleted_plugin = client.organization.plugins.delete("plugin_01Hq3vX8kZcN2mB7pR4tY9wL")
```